During review of a concert tour tracker, one engineer flags the request as incomplete: if Claude trims lookup results with code, surely something must be declared to run that code, and surely it is billed.

Neither worry applies to dynamic filtering in the Claude API's web search tool. Dynamic filtering, available with Claude 4.6 and later models and Claude Mythos Preview, runs the search from inside code execution. On `web_search_20260209` and later, the `allowed_callers` field, which controls whether search is called directly or from code execution, defaults to `["code_execution_20260120"]`. When filtering runs, the API provisions the code execution that the request needs, so the code execution tool does not have to appear in `tools`. Calls made this way add no charge beyond standard token costs. The tracker's Python tool list is already complete:

```python
tools=[{"type": "web_search_20260318", "name": "web_search"}]
```